**We swap the middle of long chats for a one-message recap and leave the latest turns alone. The diff says `messages[i..j] replaced by 1 message(s)`. What are my ways out?**

That attribution line matches `compaction_summary`, kind `blocks_replaced`: older turns replaced in place by a shorter summary, tail intact. It fails the Claude API's preserved-thinking prefix check because the history before the tail's `thinking` blocks changed.

The fixes for the related `tail_kept` break apply: send `drop_block` (a `prefix_mismatch_behavior` mode) from the compaction onward, or strip the tail's thinking as a recorded decision, never mid tool round, and measure the result. Two more routes exist. Move to simple compaction, replaying nothing older than the summary. Or, under the `compact-2026-09-04` beta, use on-demand compaction.